A logistics analyst, Mei, finds that her daily order counts never match the warehouse team's daily totals. Orders placed late in the evening seem to land on different days in the two reports.

The `/validate-data` skill, included in the data plugin of Anthropic's knowledge-work-plugins repository, lists this pitfall as timezone mismatches: different data sources use different timezones, which causes misalignment. Its examples are event timestamps in UTC set against user-facing dates in local time, and daily rollups that use different cutoff times. Either one can put the same event on two different dates.

The skill's prevention has two parts. Standardize all timestamps to a single timezone before analysis, with UTC recommended, and document the timezone used. Mei should convert both datasets to one timezone before grouping by day, then state in her report which timezone the daily figures follow.